A video-editing studio runs its render-queue software on a very large monitor, and an agent is supposed to watch the queue and restart stalled jobs. The first screenshot the agent takes makes the next API request fail.

The studio uses the computer toolset, a beta class in Anthropic's Python and TypeScript SDKs through which Claude receives screenshots of a desktop and uses the mouse and keyboard. The `screenshot` and `zoom` tools return a `BetaScreenshotResult`, which Claude reads as one image block. The SDK does not resize that image, and the Claude API rejects any image over the model's limits.

Sizing is the developer's responsibility. The driver, the studio's own code that operates the desktop, must bring each `screenshot` and `zoom` image within the limits of the model in use before returning it.